**Q: I gather the Domino Data Lab plugin for Claude comes with three agents, roughly for fixing, shipping and setting things up. Is that accurate?**

Yes. The Domino Data Lab plugin in the Claude marketplace includes three specialized agents:

- **domino-debug** handles Domino issues including app deployment problems, job failures, environment build errors, and connectivity issues.
- **domino-deploy** deploys applications, models, and endpoints to Domino, which covers deploying React/Streamlit/Dash apps, publishing model APIs, and configuring deployments.
- **domino-setup** sets up new Domino projects, environments, and configurations, including experiment tracking and GenAI tracing.

Each agent's description says to use it proactively for those tasks: domino-debug when troubleshooting errors, domino-deploy when deploying or publishing, and domino-setup when starting a new project or configuring tracking and tracing.